**Reference: the Pitch plugin's tools, sorted by verb**

Pitch is a presentation plugin in the Claude marketplace. Its listing names 24 tools, and every name opens with a verb followed by the thing it acts on. Sorting them by that verb shows how building, retrieval, sharing and workspace tools are spread across the set.

**Add, compose and delete (three tools).** These all concern slides and serve building and editing: `add-slide-from-template`, `compose-slide` and `delete-slide`.

**Create (four tools).** Three belong to building presentations: `create-presentation`, `create-presentation-with-variables` and `create-theme`. The fourth, `create-presentation-link`, belongs to sharing.

**Get (ten tools).** Five of these retrieve presentations, templates or media: `get-presentation`, `get-presentation-slides`, `get-template`, `get-template-slides-html` and `get-media`. Two concern engagement with share links: `get-presentation-link-analytics` and `get-presentation-link-visit`. Workspace information accounts for another two, `get-workspace-info` and `get-teamspace`. The last is `get-job`.

**List (seven tools).** Templates have `list-templates`. Share links have `list-presentation-links` and `list-presentation-link-visits`. The workspace has `list-teamspaces`, `list-folders` and `list-workspace-members`. The remaining tool is `list-pitch-skills`.

Several objects appear under both of the two largest verbs. Templates have `get-template` and `list-templates`, teamspaces have `get-teamspace` and `list-teamspaces`, and link visits have `get-presentation-link-visit` and `list-presentation-link-visits`. In each pair the `get` name is singular and the `list` name is plural.